**A 200 response that leaves the service account in the default workspace**

When a DELETE request returns HTTP 200 and the service account still belongs to the default workspace, that outcome is expected in the Claude API. The implicit default-workspace membership survives the request, which changes nothing despite its success status. This no-op is part of how Remove Workspace From Service Account behaves, the beta organization API endpoint at `/v1/organizations/service_accounts/{service_account_id}/workspaces/{workspace_id}`.